**Q: I review UIs that Claude Opus 4.6 builds. Is there a short checklist of what counts as generic AI design?**

Anthropic's sample `<frontend_aesthetics>` snippet, a system prompt passage for better frontend design, contains one. It tells Claude to steer clear of four things. Two are easy to spot: overused typefaces, and stale color schemes, above all a purple gradient on white. The other two call for judgment: layouts and component patterns anyone could predict, and cookie-cutter work with no character specific to its context. You can review against the same list that you put in the prompt:

```text
Avoid generic AI-generated aesthetics:
- Overused font families (Inter, Roboto, Arial, system fonts)
- Clichéd color schemes (particularly purple gradients on white backgrounds)
- Predictable layouts and component patterns
- Cookie-cutter design that lacks context-specific character
```